**Twelve targeted attacks plus five general votes**

Twelve targeted attacks, one for every pattern listed in `verifier_patterns.md`, each carried out by its own verifier, are added on top of an ordinary vote. The ordinary vote has 5 general verifiers and is settled by 4 confirms or 2 refutes, and a HOLE FOUND verdict from any of the pattern verifiers is tallied on the refute side. This layered setup is the default vote budget that math-olympiad, the competition-math plugin in the anthropics/claude-plugins-official repository, applies to the Opus tier.